A model switch made for latency on the Claude API counts as a migration, because the candidate Claude model may have breaking changes that affect the existing code. Those changes should be applied before any timing starts, either in a test runner or behind a flag. The aim is for the candidate to run exactly as it would ship. The full migration work is reserved for the model that the application ends up moving to.